How many beta headers does a developer have to remember for automatic, token-triggered summaries of a Claude conversation? Just one, and it is listed for only one API. Messages API requests, which opt in to the beta feature called threshold compaction through a `compact_20260112` edit in `context_management.edits`, are the ones that need it. No second header is listed as required for the feature. The value to send is `compact-2026-01-12`.